# How to take away someone's delegated access to smart reports in Claude Enterprise

Smart reports show how an organization on a Claude Enterprise plan uses Claude. A delegate is a member, such as a team lead, who may run those reports for assigned groups, departments, or cost centers without being an admin. These steps end that access. They require an Owner, a Primary Owner, or a custom role with both the **Analytics** and **Identity & Access** permissions.

1. Go to **Analytics > Smart reports** and click **Manage access**.
2. Find the person's row and click the "✕" (**Remove**) button. The removal applies right away, and a confirmation states that the person can no longer run reports.
3. Check the group named **Smart Reports delegates**, which smart reports created together with a custom role of the same name when the first delegate was saved. If that automatic role is the only one using the group, step 2 already took the person out of it. Otherwise, go to **Organization settings > Groups** and remove them from the group yourself.

After the person stops holding the **Smart Reports delegated admin** permission, they can't open smart reports at all, and that includes reports they ran themselves. Copies they downloaded earlier aren't affected.

**If the person is leaving the organization:** a user who is removed from the organization can't run reports anymore, and their saved scope is usually removed at the same moment. Take extra care when your identity provider removes users through SCIM. In that case, complete the steps above first, so that the old scope isn't kept if the person is added back later.